A car-rental support chat builds its own `messages` array and stamps the current time into the system prompt on every request. Before moving from Claude Fable 5.1 to Claude Fable 5.2, the developer wants to find every such mid-conversation edit.

Claude Fable 5.2 runs a prefix check, which fails with a 400 error if `system`, `tools` or earlier messages change and thinking blocks are then sent back. Code that manages its own history has two steps.

The first is a test. Run a session with `thinking-binding-controls-2026-08-01` in the `anthropic-beta` header and `thinking.block_binding.prefix_mismatch_behavior` set to `"drop_block"`. Log `input_transformations` and fix every `prefix_binding_mismatch` entry.

The second covers production. Pick `"error"`, the default, or `"drop_block"` as a stopgap, then monitor the 400 errors or the `input_transformations` entries. Nothing changes where Claude Managed Agents or the Claude Agent SDK manages the history.